After a reorganization, a music practice app wants its Claude workspace to write to a different Amazon S3 bucket. The developer's habit with databases is to unplug the old target before plugging in the new one, and that habit causes trouble here.

With customer-owned storage in Enterprise Frontier Safeguards (EFS, in beta), detaching the old bucket first can send new Sealed Safety Data to Anthropic-managed storage. The Admin API steps leave that detach out:

1. Register the new bucket.
2. Activate it, so that Anthropic checks the setup.
3. Send the attach request, a workspace update whose `inference_data_privacy.safeguards_storage` has type `external` and the new bucket's ID.

Check `transcripts_storage` too, the field that sends Transcripts and Safety Cases to a bucket. If it names the old bucket, set it to the new ID in that same request.